# Worked example: totaling a streaming call that sends `/clear`

An app built on the Claude Agent SDK uses streaming input mode, in which one `query()` call carries many user turns and each turn yields its own result message. The app sends `/clear` once. The figures below are made up for illustration.

| Turn | `total_cost_usd` on the result |
| - | - |
| 1 | 0.10 |
| 2 | 0.25 |
| `/clear` | 0.00 |
| 4 | 0.08 |
| 5 | 0.20 |

The value climbs through turns 1 and 2 because it is a running total. It drops at `/clear`, since `/clear`, `/reset` and `/new` each start the totals over; nothing else within the call does. The `/clear` turn's result has a new `session_id` and covers only what has run since the reset, and turns 4 and 5 count upward from there.

The call's estimated total is the last result before each `/clear` plus the final result: 0.25 + 0.20 = 0.45. Turn 1, the `/clear` turn and turn 4 are ignored because a later result supersedes each of them.

To know when to set aside the 0.25, the app can watch the stream. The TypeScript SDK emits `SDKConversationResetMessage` at each reset, and the Python SDK emits `ConversationResetMessage`. Python SDK versions before v0.2.137 dropped that message in the iterator, so an app on those versions counts the `/clear` turns it sends.

The reset also affects the budget setting, `maxBudgetUsd` in TypeScript or `max_budget_usd` in Python. A `/clear` starts that budget over, so turn 5 is measured against 0.20 rather than 0.45. Had the call resumed a session, the restored totals would not count against the budget either.